`baa_confirmation_required` can come back from the Claude Admin API request that attaches a bucket to an existing linked workspace, a workspace tied to one customer's user profile, while you are turning on Enterprise Frontier Safeguards (EFS). When the request returns it, take a different route: create a new linked workspace in the Claude Console.